A team whose Claude API workload has always run with no reasoning step may see a larger output-token bill after switching models. That can happen when the new Claude model keeps thinking always on. On such a model the main way to control how much is spent on thinking is the effort parameter, which a request sets as `output_config.effort`.